An IT support technician is helping a developer whose Claude Code setup behaves oddly. The machine has about twenty plugins, and the technician wants a clean baseline without switching them off one by one. He types `claude plugin disable` with nothing after it and gets `Please specify a plugin name or use --all to disable all plugins`, with exit code `1`.

The command needs either a plugin name or the `-a, --all` flag:

```bash
claude plugin disable --all
```

This disables installed plugins and plugins synced from claude.ai, without uninstalling them. Plugins that the organization requires are left enabled, and so are their dependencies, so the baseline may not be entirely empty. The flag stands alone: `--all` can't be combined with a plugin name or with `--scope`, the option that selects `user`, `project`, or `local` settings.